**`403 PERMISSION_DENIED` from Google Cloud's Agent Platform**

*Model requests from our Claude apps gateway to Google Cloud's Agent Platform return `403 PERMISSION_DENIED`. What do I check?*

There are two causes to rule out. The first is identity: the runtime may not be using the `claude-gateway` service account, which holds `roles/aiplatform.user` in the Google Cloud example. On Cloud Run, set it on `gcloud run deploy`, with `$PROJECT_ID` as your project:

```bash
--service-account="claude-gateway@${PROJECT_ID}.iam.gserviceaccount.com"
```

On GKE, bind that account through Workload Identity to the pods' Kubernetes service account so they inherit its credentials.

The second cause is model access. The requested model may not be enabled in Model Garden for the project. Enable each Claude model that the gateway should serve, since enabling one doesn't cover the others.